**Q: I figured Thomson Reuters picked Anthropic because Claude topped some benchmark. True?**

Not according to CTO Joel Hron. Thomson Reuters was one of Anthropic's earliest enterprise customers, and Anthropic's July 8, 2026 article reports that a benchmark was not the deciding factor. "The number one thing that spoke to us was Anthropic's approach to building enterprise AI," Hron said, and he cited transparency, safety and responsible AI development. The first proof point of the relationship was deep research in legal, which Thomson Reuters and Anthropic built together.